**Send file content**, off by default, can be turned on only while **Check files** is on in the beta file checks of Inference hooks (Claude Enterprise). It makes file frames, the verdict requests about files, carry the whole file where the upload route can send it, which can include parts that the app doesn't show. Enable it only if your AI security server needs the bytes and accepts request bodies up to 64 MiB, or lower **Largest file size (MB)** so that the frames fit.